**Before and after: a handler that dropped what it did not know**

A collector reads the entire Activity Feed of Anthropic's Compliance API (`GET /v1/compliance/activities`) and sends no `activity_types[]` parameter. Its organization has Security posture activities, so the responses include them with no change to the request. After a person attests to a security control (records a statement about a recommended setting or practice), `data` contains an activity with these fields, among others:

```json
{
  "id": "activity_01Hq7ZtYc4Vb2NmKx8RsPd3W",
  "type": "org_security_control_attestation_updated",
  "control": "directory_sync_enabled",
  "action": "attested",
  "status": "accepted_risk"
}
```

The activity arrives but is never stored, because the handler keeps an allowlist:

```text
for activity in page.data:
  if activity.type is not in known_types:
    skip
  store(activity)
```

Adding one entry to `known_types` would fix this case only. The handler should pass along every activity with an unfamiliar `type`, and it should be equally tolerant of field values, such as a `control`, `action` or `status` it has not seen. The revised version removes the allowlist:

```text
for activity in page.data:
  if activity.id is not in stored_ids:
    store(activity)
    add activity.id to stored_ids
```

That settles the first of the two checks for an existing full-feed integration. The `stored_ids` test prepares for the second, which concerns late activities. A Security posture activity can become queryable with a `created_at` that is already in the past, so the collector also needs a 4-hour look-back on each run and a daily 15-day re-read. Those windows overlap, and deduplicating on `id` keeps each activity stored once.